The IT team at a university library brings its own certificate authority (CA) when connecting Claude to a catalog search server. Setup refuses it, and the administrator's first instinct is to upload a fresh one right away.

With MCP tunnels in Claude Enterprise, the failure reads `the CA that you supply is not usable`, and the rest of the message names the requirement that was missed. She meets that requirement first. When doing so takes a new CA, order matters, because a tunnel holds two CAs at most. If no install uses the CA that setup refused, an Owner (Owner or Primary Owner of the organization) revokes it before the new one is added. One case differs: a CA that is in use and can't issue a server certificate for its full 90 days gets replaced, with nothing revoked at this point.